# Escalation list: EFS storage problems that go to your Anthropic account team

Many failures in customer-owned storage for Enterprise Frontier Safeguards (EFS, beta), where a workspace's Sealed Safety Data lives in your own Amazon S3 bucket, can be fixed and retested. The situations below call for your Anthropic account team.

**During setup in the Claude Console's Connect storage dialog**

- The dialog hands you a setup file whose IAM roles have fixed names, such as `anthropic-efs-ingest`. Don't run it.
- **Test setup** says Anthropic could not assume the verify role, and you had altered the bucket name in the dialog's command.
- You altered `RoleDigest` in a CloudFormation deploy, and the successful stack both predates your first deploy for this bucket and shows this bucket as `BucketName`. Your deploy modified another bucket's stack, so stop running commands and make contact immediately. An older stack that shows some other bucket is different: leave it alone and run the dialog's command for your bucket.

**While saving a workspace**

- The sole failed check starts with "Another organization's External Storage" and the error is under **Safety Case and Transcript storage**. Under **Sealed Safety Data storage**, you handle the same check yourself: pick a new bucket name with its own key and roles, and begin again at **Connect storage**.
- The bucket's roles don't have fixed names, and the message says that it can't store Cases and transcripts, or that storage can't be attached for transcripts yet. For other failed checks on such a bucket, fix the listed cause and save again.
- On Claude Platform, you want to save only **Sealed Safety Data storage**, but **Safety Case and Transcript storage** doesn't offer **Not copied to your storage**. Where that choice appears, selecting it does the job.